Dana runs developer tooling at a publishing house. She added a second policy file for Claude Code with one extra backup model, expecting it to join the existing chain, and the earlier chain vanished.

Claude Code managed settings files, meaning `managed-settings.json` and then the `*.json` files in `managed-settings.d/` in alphabetical order, usually combine lists and merge nested blocks. A few keys are replaced whole instead:

- `fallbackModel`: the later file's chain replaces the earlier chain.
- `modelPicker`: the later file's lineup replaces the earlier lineup.
- `extraKnownMarketplaces` and `managedMcpServers`: a later entry with the same name replaces the earlier entry entirely.

Dana's fix is to write the complete `fallbackModel` chain in the last file that sets it. The same care applies if she redefines a named `managedMcpServers` entry, because nothing from the earlier entry of that name carries over.